**Keeping secrets read by Code Mode out of telemetry**

A token stored in a file can be read by the JavaScript that Claude writes in Claude Code's experimental Code Mode and then handed to a different tool call. For teams that collect OpenTelemetry events, which works with Code Mode from v2.1.329, the question is whether such values should arrive at the backend. If the answer is no, don't set `OTEL_LOG_TOOL_DETAILS`; keep that environment variable unset.